`plan.md` is the file in which the approved plan from Claude Code plan mode is committed, according to Claude Academy's AI-native SDLC playbook. After the commit, the plan is part of the audit trail. Later, the PR (pull request) review play in Stage 5: Deploy checks the eventual diff against it.